A brand protection manager, covering for a colleague, receives a finished patent triage on a new wearable. He needs to know what normally happens next and who should get the file.

The memo template of the `fto-triage` skill, in the ip-legal plugin of Anthropic's claude-for-legal repository, answers both under Recommended next steps. A full freedom-to-operate (FTO) study by patent counsel is the first-line recommendation, unless the search found nothing and a comprehensive search already ran. Both conditions must hold for the exception to apply.

The template then lists design-around options if a literal read was found, and license, IPR, PGR (validity challenges) or at-risk analysis as counsel directs. Routing follows the practice profile at `~/.claude/plugins/config/claude-for-legal/ip-legal/CLAUDE.md`: the matter goes to the patent outside counsel named there.